**The releases directory and umask on Docker Compose**

The directory that receives the new `.tar.gz` archive in a Docker Compose upgrade of self-hosted Claude Managed Agents must be a permanent one, because the new stack runs from that location. Check your umask as well before extracting the archive. When it is stricter than `022`, change it:

```bash
umask 022
```

Skipping this step under a stricter umask leaves you with a new stack that doesn't start.